**What exactly is in the request that the thread helper sends right after a refusal? Asking as a C# user of Claude's message threads who seeds the helper with a few starting messages.**

The next turn is a create request for a new thread, since a refused turn can't be removed by a continue request. Besides whatever you pass to that next call, it carries the conversation from before the refused turn and every message that's still staged. Staged means added with `thread.Append(...)` (Go uses the same name; PHP: `$thread->append(...)`; elsewhere `thread.append(...)`) or given when you created the helper, so unsent seed messages go out again. If one of them led to the refusal, take `thread.Params`, remove that message, and start a new thread from the params. Message threads are in beta.